A communications coordinator at an animal shelter is the entire marketing department. She has a spring campaign to plan, a long annual report to present, and nobody to check her drafts.

The marketing skills in the Claude for Nonprofits plugin cover each of those jobs. Anthropic groups them under the heading "Reach more people, in your voice." With them she can plan a campaign for the team she has, which here is one person. She can draft in the organization's voice, turn the report into a deck, and get a second read before anything goes out. The plugin comes installed for every verified nonprofit. Anthropic's suggested starting point is to give Claude the organization's context, and that setup includes teaching Claude how the organization writes.